The on-call starter instruction in Anthropic's Claude Tag guide for startups (November 13, 2026) is a message a team posts in a Slack channel to tell Claude how to handle alerts there. It asks Claude to put data ahead of theory and to limit draft pull requests to contained fixes. The full wording is:

```
@Claude remember for this channel: monitor alerts and immediately triage each one in its own thread. Check for an existing ticket. Query the data first, then theorize, and separate what you verified from what you inferred. If it's real, name the likely root cause with links, tag the owner, and open a draft PR only if the fix is contained. If no action is needed, say so. After each incident, add what you learned to [lessons file].
```